Open items for one branch of a dance school franchise have sat untouched for a week. The branch's security results stopped loading, so nothing can confirm or clear them.

This happens in the daily Security posture check for the Claude Compliance API when an organization that returned a 200 from the Security posture endpoint returns a 404 on several runs in a row. A person looks into the cause once, but the cleanup is the same whatever they find:

- Resolve the organization's placeholders (stand-ins for what the Activity Feed store or the endpoint lacks) and its unresolved mismatches, with no review.
- Keep calling the organization on each run.
- If it returns a 200, reopen those placeholders and mismatches.

Reopening needs the records, so mark them resolved instead of deleting them.